Prompt caching in the Claude API lets a request reuse context that an earlier request stored. Turn 2 of the Claude Cookbook's multi-turn example, published August 14, 2024 and run on `claude-sonnet-4-5`, showed the reuse in numbers. Turn 1 had written 187,360 tokens to the cache, nearly all of them the text of Pride and Prejudice in the system prompt. Turn 2 read every one of those 187,360 tokens back and wrote only 36 new tokens.